Calls and meetings are served from Claude by three tools named `search-meetings`, `search-call-recordings-by-metadata` and `get-call-recording`. Emails are served by three more, of which two are search tools (`semantic-search-emails` and `search-emails-by-metadata`) and one is `get-email-content`. This set of six comes with the Claude marketplace integration for Attio, a customer relationship management (CRM) product.